**Running a codebase-wide change in parallel with Claude Code**

A change as broad as moving `src/` from JavaScript to TypeScript can be split into 5 to 30 independent units, each handled by its own background subagent in an isolated worktree. The bundled skill that does this is `/batch`:

```
/batch migrate src/ from JavaScript to TypeScript
```

Codebase research and a plan come first, and the subagents start once that plan is approved. Every subagent implements and tests its unit, then opens a PR or reports what happened. Without a git repository, you need a `WorktreeCreate` hook to create the worktrees and Claude Code v2.1.281 or later.